**Required tag keys and the Admin API**

A required tag key is a project tag key that an organization demands on newly created projects. People in claude.ai can change its value on a project but can't remove it. An Admin API key with the project tag scopes can remove that value. The Claude Admin API, where project tags are in beta, doesn't indicate which tag keys are required, so its responses won't tell a script that a removal affects one.